One permission row can stand for a whole set of product features in a Claude Enterprise custom role, so a tally built from Admin API results has to expand it. The set has limits: model access and admin-panel permissions prefixed `permission_` fall outside it, and `inference_hooks_inspection` is held only when a row names it. Such blanket rows have an `organization` resource. The action is `capability_access_all` when every feature is covered, and `capability_access_all_ga` when beta and research preview features are excluded.